**CMEK attachment is permanent**

A customer-managed encryption key (CMEK) that has been attached to a Claude Platform workspace can't have that attachment undone. Deleting the key has a second consequence: Anthropic can't recover the data that the key protects. Both points deserve review before the third Admin API call in CMEK setup, which updates the workspace with the external key's ID.